Marguerite, an account executive, has a renewal call with her largest customer tomorrow. Her usual preparation is a scavenger hunt: she checks the invite to see who is attending, scrolls back through team chat, searches her inbox for the last thread, and digs out what she wrote down after the previous meeting.

Claude Cowork can take on that preparation. It helps a user get ready for a major call by pulling context from four places: the user's calendar, Slack, email and past meeting notes. Those are the same places Marguerite has been visiting one by one.

Call preparation is multi-step work, and Claude Cowork lets a user delegate complete, multi-step work to Claude. Marguerite can hand over the gathering as one job. If she wants to provide input, for example on which issues matter most for this renewal, she can work alongside Claude on it.